The Simple Review Command is the first of the common patterns in the README of the command-development skill, part of the plugin-dev toolkit in Anthropic's anthropics/claude-plugins-official repository. It shows a Claude Code slash command at its most basic: a Markdown file whose YAML frontmatter holds one field, `description`, and whose body is a single prompt sentence.

```markdown
---
description: Review code for issues
---

Review this code for quality and potential bugs.
```

This example uses no arguments, file references or bash execution.